**Q: Do I have to switch to a DM every time I want Claude Tag to touch my own calendar? It's annoying when the date came up in the team channel.**

You can stay in the channel, where this feature is available to your organization. Claude can use the personal connectors you set up in your own Claude account, such as your calendar, inbox, or issue tracker, when a request you make in the channel needs them. For example:

```
@Claude add Thursday's launch review to my calendar
```

Claude works under your name in that tool, and it shows you a prompt that only you can see before using your connectors. Keep in mind that what Claude posts back is visible to everyone in the channel, like any other reply.